**Troubleshooting: `claude plugin validate` reports `Validation failed`**

*Symptom.* You ran `claude plugin validate ./my-plugin` on a Claude Code plugin directory and the result was `Validation failed`, instead of `Validation passed` or `Validation passed with warnings`.

*Why it matters.* This command is the authoritative check for the plugin manifest, `plugin.json`. A type, path, or unknown-key problem that fails validation is also reported by Claude Code when it loads the plugin.

*Causes to check in the manifest:*

- **Type mismatch.** A field holds a value of the wrong type.
- **Bad path.** A referenced path doesn't exist, or it escapes the plugin root.
- **Unknown key in a strict object.** Four kinds of object accept only the keys Claude Code knows: `userConfig` options, `channels` entries, `lspServers` configs, and `monitors` entries. One stray key in any of them is an error and stops the plugin from loading.

*Errors in MCP server entries.* On Claude Code v2.1.281 or later, the command also inspects each MCP server the plugin declares. It looks in `.mcp.json`, in any `.json` file named by the `mcpServers` key, and at entries written inline in `plugin.json`. The errors it can raise there include:

- an entry that Claude Code would drop when loading the plugin
- a `${user_config.KEY}` reference whose option is not declared in the manifest
- a remote `url` that is not a valid absolute URL

For the second item, a server entry that mentions `${user_config.api_token}` needs an `api_token` option under `userConfig`. Earlier Claude Code versions do not run these MCP checks.

*After the fix.* Run the command again. `Validation passed` confirms that the manifest loads.